**SSH sessions turned off by a wrongly typed managed value**

If SSH sessions stop being available in Claude Desktop v2.26454.0 or later after a managed settings change, check whether the host list is really an array. Desktop treats something like `true` or a JSON object as an empty list, which switches SSH sessions off until the value is fixed. A `null` is handled differently and behaves as though the key had never been set. The key to inspect is `sshHostAllowlist`.